An hour into a design discussion with Claude Code, game developer Joon wants two kinds of help: one helper that already knows everything said so far, and another that keeps in touch through messages. An ordinary subagent starts fresh and hands back a final result, which matches neither wish.

The Agent tool, which normally spawns subagents, can launch two other things under certain conditions.

- **A fork.** Wherever fork mode is on, the tool can launch a forked subagent, which inherits the full parent conversation instead of starting fresh. That covers Joon's first need.
- **A teammate.** With agent teams enabled, an Agent call that carries a `name` can launch a teammate in place of a subagent. A teammate reports back through team messages rather than by returning a result.

Joon needs fork mode on for the first option and agent teams enabled for the second.